**Parent organization keys cannot read attestation comments**

A key created for a parent organization, or any key created outside the organization being read, gets null in every attestation `comment` from `GET /v1/compliance/organizations/{organization_id}/security_posture` in the Claude Compliance API. Sending the request again changes nothing, because comments are readable only with a key created in that organization. The `attested_by` field still comes back just as it would for such a key. Whether the endpoint returns comments for the organization at all remains unknown from this response. The `comments_status` value for this case is `requires_organization_key`.